# Troubleshooting: Claude's Answers Miss Context in a RAG Application

**Applies to:** applications built with the Claude API that use Retrieval Augmented Generation (RAG), where documents are split into chunks (smaller pieces of text) and only the chunks relevant to a question are placed in the prompt.

**Symptom.** Claude's answer lacks information that appears somewhere in the document.

**How the flow should go.** When a user asks "What risks does this company face?" about a financial report, the application searches its chunks, locates the "Risk Factors" section, and includes just that chunk in the prompt.

**Possible cause.** A known challenge of RAG is that the included chunks might not contain all the context Claude needs. Since the prompt carries selected pieces and not the full document, material that sits in a chunk the search did not select never reaches Claude.

**What to check.**

- Look at the chunks that were actually sent for the failing question, and see whether the missing information is in them.
- Review how the text was chunked, because that choice determines what each chunk holds.

**Chunking options.** Text can be chunked in many ways. One method splits documents into equal-sized portions. Another follows the document's structure, creating chunks from headers and sections, so that a part such as "Risk Factors" forms a chunk. Each approach has trade-offs, and those need to be evaluated for the specific use case, so compare the options against the application's own documents and questions.